A writing coach app handles declined requests gracefully, or so its developer thought. When a safety classifier declines a request, the app adds a line to the conversation telling Claude Opus 5.6 what happened and then continues. In the next reply, the model sometimes remarks that the refusal looks like a mistake, which confuses the writer on the other end.

This is a known behavior of Claude Opus 5.6: if an application tells it about a refusal and carries on, it might say that the refusal looks mistaken. The remedy lies in how the refusal is described. Anthropic provides suggested wording for this purpose, and the developer should use it in place of the home-made line that follows a `stop_reason: "refusal"` response. The wording reduces such remarks, so some might still appear.